Lowering the cost of delegated reading in a Claude Managed Agents (beta) multiagent session takes two moves. First, create another agent on a smaller model of the current generation, keeping its `system` prompt tightly scoped and its tools to the necessary ones. Second, add its ID beside the `self` entry in the coordinator's list of delegates. That list is the roster, written in Python under `subagents` in the `multiagent` block:

```python
"predefined_agents": [worker.id, {"type": "self"}]
```